Plugins in Claude, which bundle skills and connectors for a role, come from a few places: Anthropic's pre-built set, ones you add or build, and ones your organization provisions. The origin determines whether you can edit them. Pre-built plugins and the ones you add or build are yours to edit. You can't edit a plugin your organization manages, and you can't edit one that a teammate shared with you.